A federation rule that Terraform already manages can be identified by referencing its `id` attribute, while a workspace can be named directly with a quoted tagged ID that starts with `wrkspc_`. Both approaches appear side by side below: the rule comes from `anthropic_federation_rule.example_federation_rule.id`, and the workspace is a placeholder string. This is the usage example that the Anthropic Terraform provider (public beta) documents for its `anthropic_federation_rule_workspace` resource.

```terraform
resource "anthropic_federation_rule_workspace" "example_federation_rule_workspace" {
  federation_rule_id = anthropic_federation_rule.example_federation_rule.id
  workspace_id       = "wrkspc_01AbCdEfGhJkLmNpQrStUvWx"
}
```